A receiverId of 0 means "everyone" when an app shares a file in a Zoom Video SDK for Web session. To reach a single participant, the app supplies that participant's `userId` in the same position. Both cases go through the chat client, so the code first calls `client.getChatClient()` and then awaits `chatClient.sendFile`, following the Zoom plugin for Claude.

```javascript
const chatClient = client.getChatClient();

await chatClient.sendFile(file, userId); // one specific user
await chatClient.sendFile(file, 0);      // everyone
```